**We can't migrate off API keys this quarter. Is our company allowed to keep them for a while under CVP Defense Access?**

Yes, until December 15, 2026, the Cutoff Date in Anthropic's Cyber Verification Program (CVP). Before that date, an organization's Defense Access grant permits API keys only if each key meets all four conditions:

1. It is stored in a secrets manager or password manager.
2. It is assigned to a single person or workload.
3. It is kept out of source code.
4. It is replaced at least every 7 days.

Anthropic may also limit the lifetime of API keys under a Defense Access grant to 7 days, and may disable API keys on the Granted Workspace from the Cutoff Date. By then you need short-lived credentials from your platform's native identity service.